Jonas leads a group of UX designers and has been booking each of them for every working hour. Urgent fixes keep arriving, nobody has time to learn the new prototyping tool, and he asks how full a designer's week should really be.

According to the capacity-plan skill in Anthropic's Operations plugin, individual contributors (ICs) and specialists should have a target utilization of 75-80%. Utilization is the share of a person's working hours that is allocated to work. The skill's note for this role type is "Leave room for reactive work and growth", which covers both the surprise fixes and the learning time Jonas's team lacks. In a plan made with `/capacity-plan`, he would compare each designer's utilization with that 75-80% range.